Three steps let application code recover from a declined request on Claude Platform: notice the refusal, resend the request to another model, and continue the conversation with that model. Cloud platforms add conditions for fast mode. On Claude Models on Google Cloud (Google managed), omit the `fast-mode-2026-02-01` beta, because a standard-speed request that includes it returns a 400 error. On Microsoft Foundry, where fast mode has separate model IDs, name a deployment of a different model, without `-fast`. Alongside server-side and client-side fallback, this approach is known as your own retry, or retrying a refused request on another model.